# Interview Exercise: "How Long Can We Count on This Claude Model?"

A platform team uses this question when hiring: *"We run Claude Sonnet 5.6 on five platforms. How long will it stay available?"*

**A weak answer** names one date and stops.

**A passing answer** gives the date with its wording and scope. Claude Sonnet 5.6 retires not sooner than December 21, 2027, the same as Claude Opus 5.6. This is an earliest possible date, and it is Anthropic's commitment for the platforms that Anthropic operates. Partner-operated platforms set dates for themselves. The candidate may add that the other two latest models have earlier floors: November 9, 2027 for Claude Fable 5.2 and October 7, 2027 for Claude Haiku 5.5.

**A strong answer** sorts the platforms:

| Platform | Lifecycle |
| :-- | :-- |
| Claude API | Anthropic's schedule |
| Claude Platform on AWS | Anthropic's first-party lifecycle |
| Microsoft Foundry | Claude API schedule |
| Amazon Bedrock | Sets its own dates |
| Claude Models on Google Cloud (Google managed) | Sets its own dates |

**Follow-up: "How would you tell the two AWS deployments apart?"** The model ID gives it away. Claude Platform on AWS uses Claude API IDs such as `claude-opus-5-6` (the dateless form where an alias exists), not Bedrock-style IDs. A string like `global.anthropic.claude-opus-5-6` belongs to Amazon Bedrock.

**Follow-up: "What does a Foundry request send to select the model?"** It sends the deployment name. That name defaults to the Claude API model ID, or to the alias when the model has one.

**Follow-up: "Which endpoint types does the Google managed offering have?"** Claude Models on Google Cloud (Google managed) has three: global, multi-region and regional.